Stopping Claude Code from running any shell command that mentions dropping a table takes a short bash script. It reads stdin, extracts the command with jq, and exits 2 on a match:

```bash
#!/bin/bash
INPUT=$(cat)
COMMAND=$(echo "$INPUT" | jq -er '.tool_input.command // ""') || { echo "Blocked: can't read hook input" >&2; exit 2; }
if echo "$COMMAND" | grep -qi "drop table"; then
  echo "Blocked: dropping tables is not allowed" >&2
  exit 2
fi
exit 0
```

Claude reads whatever went to stderr as feedback. Input that jq cannot read blocks the call too, whereas an absent command yields an empty string and no decision. The script is registered as a `PreToolUse` hook.